**Q: I came across a file called generate-account-plan in Anthropic's knowledge-work-plugins repo. What does it do, and what do I have to give it?**

A: It is a command in the partner-built Common Room plugin, which lives in the anthropics/knowledge-work-plugins GitHub repository and connects Claude to Common Room's MCP server. The command produces a comprehensive strategic account plan for one company. Its single input is a company name or a domain, as the file's header shows:

```
---
description: Generate a comprehensive strategic account plan
argument-hint: <company name or domain>
---
```

Whatever you supply fills the `$ARGUMENTS` placeholder in the opening instruction, which reads: Generate a comprehensive account plan for "$ARGUMENTS".